**Q: I'm curious how Ruby-friendly the first Anthropic SDK alpha was. Could I turn a model object into JSON or get decent output while debugging?**

Yes on both counts. Version 0.1.0-alpha.1 of the Anthropic Ruby SDK (anthropic-sdk-ruby), released on 2025-04-08, implemented `to_json` for the SDK's base model. "Model" here refers to the SDK's data classes, not to a Claude model. For debugging, the client gained improved `.inspect` output.

Two more language-level features arrived in that release. The SDK implemented unions, which are types whose value can be one of several alternatives. The client also gained support for rightward assignment, the Ruby syntax that places the value on the left of `=>` and the assignment target on the right.